**Code Review: Stale Model IDs and Response Assumptions**

A pull request adds this Python configuration to a service that calls the Claude API:

```python
MODELS = {
    "cheap": "claude-3-5-haiku-20241022",
    "cheapest": "claude-3-haiku-20240307",
    "mid": "claude-3-7-sonnet-20250219",
    "mid_backup": "claude-3-5-sonnet-20241022",
    "large": "claude-opus-4-1-20250805",
}
```

**Blocking: every entry is retired.** None of these models is available on the Claude API any longer.

- `claude-3-5-haiku-20241022` (Claude Haiku 3.5) and `claude-3-7-sonnet-20250219` (Claude Sonnet 3.7) both retired on Feb 19, 2026.
- `claude-3-haiku-20240307` (Claude Haiku 3) retired on Apr 20, 2026.
- `claude-3-5-sonnet-20241022` (Claude Sonnet 3.5) retired on Oct 28, 2025. Its sibling `claude-3-5-sonnet-20240620` went the same day, so swapping the date suffix does not help.
- `claude-opus-4-1-20250805` (Claude Opus 4.1) retired on Aug 5, 2026. Stepping back to `claude-opus-4-20250514` (Claude Opus 4) fails too, as it retired on Jun 15, 2026, alongside `claude-sonnet-4-20250514` (Claude Sonnet 4).

**Caution: do not substitute `claude-opus-4-5` for `large`.** Claude Opus 4.5 is deprecated and retires on Jan 22, 2027, so this entry would need changing again. `claude-opus-5-6` is the current Opus.

**Suggestion for the two low-cost entries.** Collapse them into one entry for Claude Haiku 5.5, the current Haiku. Confirm its exact ID through the Models API instead of constructing one.

**Follow-up for the calling code.** Once Claude Haiku 5.5 is in place, add a check for `stop_reason: "refusal"`, which its safety classifiers can return. No server-side fallback exists for that model, so the service has to decide what happens next.